**New to test tooling here. What can I actually ask the BrowserStack plugin for Claude to do just by typing normal sentences?**

The plugin's Claude marketplace listing names five kinds of work that it says can be driven "all from plain English prompts." You can create test cases and test runs. You can launch sessions on real browsers and devices. Accessibility checks and visual checks can be run the same way. When something breaks, you can pull the failure logs, and you can get AI root cause analysis, meaning an AI-produced explanation of why the failure occurred. BrowserStack's listing calls this capability "Test with natural language."